**Starring a channel in Zoom Team Chat must be somewhere under the channel endpoints, right? I can't find it.**

It isn't filed there. The Zoom Team Chat API puts starring in the Chat Sessions tag, on a user path: PATCH `/chat/users/{userId}/events` stars or unstars a channel or a contact user, with operation ID `starUnstarChannelContact`. The same call handles both kinds of target and both directions.

Chat Sessions has only one other operation, GET `/chat/users/{userId}/sessions`, which lists a user's chat sessions (`getChatSessions`). Both are listed in the Zoom plugin's `team-chat.md` endpoint inventory in anthropics/knowledge-work-plugins, under the base URL `https://api.zoom.us/v2`.